The Claude API learns which organization webhook endpoint to delete from the URL path. The caller places the endpoint's ID, a string whose length may be at most 2048, right after `/v1/organizations/webhooks/` in a `DELETE` request. That segment is the path parameter `webhook_endpoint_id`, and the beta method Delete Organization Webhook Endpoint has no other path parameter. Without the `anthropic-beta: webhooks-2026-10-07` header, the request returns `404`.